**Why a returning session may have no history**

A message sent on an old `session_id` can arrive at a brand-new pod that remembers nothing. This happens in the Claude Agent SDK hosting cookbook's Kubernetes tier after the session's pod has been reaped, since reaping removes `/data`, where transcripts are kept. Before that point, during the idle-timeout window, the same pod picks the conversation up again just as the Docker and Modal tiers do. In the cookbook's words, "sessions outlive the curl, not the cluster." It accepts this for a demo and calls for storage that outlasts pod recycling in production.